**Questions and answers: assets and cash disclosures in the financial-statements skill**

These answers reflect the `financial-statements` skill in the finance plugin of Anthropic's knowledge-work-plugins repository. The skill does not give financial advice, and it says qualified financial professionals should review statements before reporting or filing.

**What is a cash equivalent?**
In the skill's cash flow statement notes (ASC 230 / IAS 7), it is a short-term, highly liquid investment whose original maturity is 3 months or less.

**Where does it sit on the balance sheet?**
Cash and cash equivalents is the first current asset in the reference format. Short-term investments have their own line directly below, followed by accounts receivable (net), inventory, and prepaid expenses and other current assets.

**Which assets are non-current?**
The format lists property and equipment (net), operating lease right-of-use assets, goodwill, intangible assets (net), long-term investments and other non-current assets.

**Which period-end adjustments concern receivables and inventory?**
Receivables are shown net of the allowance for credit losses, and the bad debt provision adjusts that allowance using aging analysis and historical loss rates. Inventory adjustments are write-downs for stock that is obsolete, slow-moving or impaired.

**How does the cash flow statement treat an asset obtained without paying cash?**
Non-cash investing and financing activities are disclosed separately. The skill's examples are assets acquired under leases and stock issued for acquisitions.

**Which cash payments must be disclosed?**
Interest paid and income taxes paid must both be disclosed. Either the face of the statement or the notes is an acceptable location.